Priya manages operations at a furniture maker, and her team keeps its work plans in Asana. She spends much of her day talking through plans with Claude and is tired of switching windows to look up a task or record a change. The Asana connector, listed in the Claude marketplace on claude.com, addresses this. It connects Claude to Asana to coordinate tasks, projects, and goals. The listing says it gives access to Asana's Work Graph directly from Claude, where four kinds of action are possible: searching, creating, updating, and tracking. Those actions apply to tasks, projects, and goals alike. To set it up, Priya opens the Asana page in the marketplace and selects "Add to Claude," which opens in a new tab.